**With `forceRemoveDeletedPlugins` on, how does Claude Code decide a plugin counts as "deleted"? I renamed one and don't want it wiped.**

A rename recorded in the `renames` map doesn't count as a removal. When your `marketplace.json` has `"forceRemoveDeletedPlugins": true`, Claude Code checks at session start, once the user's copy of the marketplace has picked up your changes. It compares what that user installed from your marketplace against two things: the plugin entries and the top-level `renames` map, which links former names to current ones. A plugin that is neither listed nor renamed is treated as removed.

If `formatter` became `code-formatter`, record it like this:

```json
"renames": {
  "formatter": "code-formatter"
}
```

Without that mapping, an installed `formatter` would match nothing and be treated as removed.